`list_agents` is one of two delegation tools given to the coordinator's thread in a Claude Managed Agents multiagent session (beta). It shows the roster, the agents that the coordinator can delegate to. Its partner, `send_to_agent`, hands a roster member a task or sends it a message. The coordinator receives both tools automatically and decides when to call them, so the client contains no orchestration code and still creates one session and reads one stream.